Each night, a script maintained by Hana, a build engineer, calls `claude -p` in auto mode to triage failing tests. Her company sends its API traffic through a gateway. This morning's log shows:

```text
API Error: 400 Auto mode needs a newer version of Claude Code
```

The first fix is to update Claude Code using the steps for the way it was installed on the build machine. After updating, she reruns her `claude -p` command; a colleague using Claude Code interactively would restart it instead.

Hana should also note the installed version. On v2.1.345 or later, the gateway may be removing auto mode's server-side check. The API gives this same refusal when that check is missing from a request, so on those versions she should debug the auto mode checks and look at what the gateway passes along.